A life science researcher who needs to install scvi-tools and configure an environment for it can find instructions inside Anthropic's Bio-Research plugin, a package of MCP server integrations and analysis skills for early-stage life sciences R&D. The plugin is kept in the anthropics/knowledge-work-plugins repository on GitHub. Its scvi-tools skill carries the installation and configuration guidance in a reference file called `environment_setup.md`.